Devon is building a loading animation for his Claude Code mod. After an edit, the pane still shows its heading and buttons in his terminal, but where the animation used to be there is a faint line of text:

```text
my-mod: Client client/spinner.js: boom
```

This is how the terminal reports a failed `Client`. A `Client` is the element a mod uses for a region drawn by a second file of its own, meant for animation and pointer input. When that file fails, Claude Code in the terminal puts a dimmed line in the `Client`'s place. The rest of the mod's drawing keeps showing, so the heading and buttons remain.

The line points Devon to the problem: it names his mod, `my-mod`, and the file, `client/spinner.js`, followed by the message `boom`. That file is where he looks for his mistake.